Significantly faster output token generation, at premium pricing, is what the "fast" inference mode gives a Claude Managed Agents agent; otherwise the default is "standard". Some models lack support for `fast`, and an invalid combination is rejected when the agent is created. Terraform users can see which mode applies by reading `model.speed` from the Anthropic provider's `anthropic_beta_agent` data source.

```hcl
output "uses_fast_mode" {
  value = data.anthropic_beta_agent.lookup.model.speed == "fast"
}
```